# Two names for most settings: how Claude Desktop configuration is expressed

Most managed settings in Claude Desktop can be written in two ways. The MDM key is a flat name for plist or registry deployment. The JSON shape nests the setting in a group, for a local file or bootstrap remote configuration. The two names often differ, so one cannot safely be guessed from the other.

The model keys from v2.110.0 (2026-09-15) show the pattern. All four belong to the `models` group, and each drops the word "model" from its field name. `defaultModelEffort` becomes `models.defaultEffort`, with the values `low`, `medium`, `high`, `xhigh` and `max`. The boolean `alwaysStartWithDefaultModel` becomes `models.alwaysStartWithDefault`. `modelCatalogEnabled`, the boolean for model catalog metadata, becomes `models.catalogEnabled`, and the string `modelCatalogUrl` becomes `models.catalogUrl`.

Release v2.7032.0 (2026-09-22) supplied two further cases. In `mcpScheduledTaskApprovalLifetimeDays`, an integer for the lifetime of scheduled-task tool approvals, the prefix turns into the group name. `keepAwakeEnabled`, the boolean that allows keep awake, keeps its full name inside `workspace`:

```json
{
  "mcp": { "scheduledTaskApprovalLifetimeDays": 14 },
  "workspace": { "keepAwakeEnabled": true },
  "models": { "defaultEffort": "high", "alwaysStartWithDefault": false }
}
```

One setting from v2.7032.0 follows neither route. `disableLocalConfigCache` keeps only the organization ID and restrictions on disk, and it is set in the Claude admin console only. An administrator who wants it uses the console rather than a plist, registry entry or JSON file.